Magnific Agent is the creative agent of the AI creative platform Magnific, and it is built on Claude. It takes enterprise teams from a creative brief to finished assets in one conversation. When a user asks for something such as a launch video for their brand, Claude does the reasoning: the agent plans the steps, chooses the right generation models, calls Magnific's image, video, audio and upscaling tools, reviews the results and iterates.